**Rebuilding on a new cluster, side by side with the old one**

A moving company's quote estimator is migrating from one EKS cluster to its replacement, and both will run for a week. The team wonders whether their existing registration with Anthropic covers the newcomer.

It doesn't. In Workload Identity Federation (WIF), a federation issuer describes who signs the pod tokens, and every EKS cluster has a unique OIDC issuer. Each cluster therefore gets its own federation issuer, defined by three fields:

```json
{
  "name": "prod-eks-uswest2",
  "issuer_url": "https://oidc.eks.us-west-2.amazonaws.com/id/6FA42E7BFDE8549CB...",
  "jwks": { "type": "discovery" }
}
```

`issuer_url` must be exactly the `iss` claim in that cluster's tokens. `jwks` uses discovery mode because EKS issuers expose a public JWKS endpoint. The new cluster's URL comes from the AWS CLI:

```bash
aws eks describe-cluster \
  --name <cluster-name> \
  --query "cluster.identity.oidc.issuer" \
  --output text
```